**What's the built-in way to get two humans on every pull request Claude Tag opens? I'd rather not write any automation.**

Use GitHub's own setting that requires two approving reviews. Configure it in a branch protection rule or a ruleset, and do so on each branch that Claude opens pull requests against. It's needed because Claude Tag is the author of its pull requests, which means that under a one-review rule the person who requested the change could approve and merge alone.

Keep in mind that the setting isn't specific to Claude: pull requests from people will need two approvals too. Alongside it, turn on dismissal of stale approvals when new commits are pushed, so that an approval doesn't carry over to a later push.